**We never enabled EFS on this AWS account. As an Enterprise Frontier Safeguards platform on Amazon Bedrock, do we still need to disable it explicitly?**

Yes. Otherwise the account can inherit Enterprise Frontier Safeguards (EFS) and Enterprise Data Controls should your AWS Organization enroll. Opt out of each program separately:

```bash
aws bedrock put-trusted-access-program-account-enrollment \
  --program-identifier anthropic-efs \
  --opt-in disabled \
  --region us-east-1

aws bedrock put-trusted-access-program-account-enrollment \
  --program-identifier anthropic-edc \
  --opt-in disabled \
  --region us-east-1
```

The first call handles EFS and the second handles Enterprise Data Controls. Check the account before running them: turning these off could also end zero data retention, so an account that has it is the wrong one to use.